# Worked Example: Look First, Then Build, with the Alteryx Plugin for Claude

The Claude plugin marketplace on claude.com presents the Alteryx plugin as a way to find Alteryx assets, to answer business questions with Alteryx Auto Insights, and to build and run workflows for governed, repeatable business analysis. This hypothetical example uses the first and last of those purposes.

**The situation.** An analyst needs a workflow that reconciles two datasets and does not know whether a colleague has already built one.

**Step 1: establish what exists.** The right approach depends on what is already available, which is the condition the listing gives for `alteryx-asset-discovery`. That skill is for finding and verifying existing Alteryx assets and datasets ahead of any design or build work, and locating workflows, macros or data falls within its scope. The analyst would ask it to look for related workflows and macros along with the datasets.

**Step 2: work on the solution.** Reconciliation is one of the uses listed for `alteryx-designer`, as is data preparation. The skill's description names six actions on Alteryx workflows, macros and analytic apps: inspect, build, edit, run, repair and validate. It includes `.yxmd`, `.yxmc` and `.yxwz` artifacts. The next move depends on the search:

- If a suitable workflow turned up, the analyst would have it inspected, then edited or repaired where needed.
- If nothing suitable was found, the analyst would have a new workflow built.

**Step 3: run and check.** Either way, running and validating the workflow are also actions that the `alteryx-designer` description covers.